The forward proxy setup for a Claude Enterprise MCP tunnel comes first in a new install, ahead of the Helm setup or the Docker Compose setup. Its prerequisites apply to every install, new or running. You need the address of a forward proxy that permits the tunnel stack's connections to Anthropic, and a path for other outbound connections, such as image pulls. If your organization has an IP allowlist, the forward proxy's egress address needs an entry on it.